**Why tables typed into text fields fail in print**

Markdown pipe rows, ASCII art, box-drawing characters and glyphs such as ■ and □ come out literally on the page when they are placed in a `text` field, and they fail print-safety. Anthropic's `k12-lesson-differentiation` skill therefore bans them on its Word path, the route that renders `differentiation.json` into Word documents. A row-and-column organizer, a data table or a "complete the table" task is declared structurally, with empty-string rows supplying ruled space for students to write. The block that does this is `{"type": "table", "headers": [...], "rows": [[...]]}`.